**Spending practice time on strategy instead of data entry**

Someone rehearsing consulting cases wants to think about strategy, yet typing figures into cells and arranging a spreadsheet is repetitive work that stands in the way. That chore can be handed to Claude. Because Claude is able to extract data from a case, construct a financial model, and examine a person's analysis, one tool covers both the setup and the critique. Claude Academy presents this use case as practicing case interviews with feedback.